**`extracted_variables` in the Claude Cookbook synthetic test data recipe**

`extracted_variables` is the Python dictionary that holds one generated test case in the Claude Cookbook recipe "Generate synthetic test data for your prompt template". For each name in `variables` (the template's `{{double-brace}}` placeholders), the code looks for an XML tag of the same name in `result`, the response from `claude-sonnet-5-5`. The search covers only the text from the `<variables>` tag onward. A value is stored, stripped of surrounding whitespace, only if the tag is matched.

```python
extracted_variables = {}
for var in variables:
    var_match = re.search(f"<{var}>(.*?)</{var}>", result[result.index("<variables>") :], re.DOTALL)
    if var_match:
        extracted_variables[var] = var_match.group(1).strip()
```